Comparing campaign results with the rest of an industry calls for benchmarks, ideally backed by citations that can be checked. A marketer willing to wait a few minutes can get a thorough, cited report drawn from online sources and from every tool they have connected to Claude. This deeper investigation, which goes beyond a simple search, is Claude's Research feature.